A follow-up that says "just following up" or "just bumping this" announces that it has no content, so Claude removes both phrases from an owner's outreach. The closer "let me know if you have any questions" gives way to a real ask. Two more swaps make the wording plainer: "I want to" in place of "I'd love to," and "when you get a chance" in place of "at your earliest convenience." All of these edits are set out in the Slop Test, a reference file of the outreach-composer skill in Anthropic's small-business plugin.